**I read that the TRES data collection skill polls my wallets and tells me when it's safe to validate balances. Is that available?**

Not in v1. The `tres-data-collection-commit` skill, in the TRES Finance plugin of anthropics/claude-plugins-community, describes that behavior as a future enhancement that is not implemented. The idea is an optional wait inside the skill until the commit (the Tres Finance on-chain data collection run) completes. It would poll `internalAccount.status` until every targeted wallet is back to `READY` and `lastSyncedAt` is newer than the time the commit was triggered. At that point it would notify the user that the balance validation skill can safely be run. Version 1 exits as soon as the commit has been triggered.